A hotel chain's .NET backend uses Claude in two places. Guests chatting at the virtual front desk watch answers being typed out, while welcome letters are generated silently and printed later. Both features need the finished reply, and the developer wonders whether one approach should serve both.

The Claude API C# SDK has two routes to a stream's final `Message`. The letters need only the result, so `await client.Messages.CreateStreaming(parameters).Aggregate()` fits. The chat must also handle events, so it chains `.CollectAsync(aggregator)` onto `CreateStreaming(parameters)`, where `aggregator` is a `MessageContentAggregator` that collects events during the loop, and calls `aggregator.Message()` afterwards (`BetaMessageContentAggregator` is the class for `client.Beta.Messages`). Each stream should use just one of the two. Every pass over a stream sends a new request, so combining them on the same reply calls the API twice.